**An override that has no effect behind a plain proxy**

Elena copied a fix from a sister team that uses a gateway: keep the betas switch and add an override beside it.

```
CLAUDE_CODE_DISABLE_EXPERIMENTAL_BETAS=1
CLAUDE_CODE_AUTO_MODE_SERVER=1
```

Her own Claude Code self-hosted runners (public beta on Team and Enterprise plans) reach the Anthropic API through `HTTPS_PROXY`, and she is preparing them for auto mode's checks moving to the server before February 16, 2027.

The borrowed fix doesn't suit her setup. When sessions call the Anthropic API directly or through `HTTPS_PROXY`, `CLAUDE_CODE_AUTO_MODE_SERVER=1` doesn't override `CLAUDE_CODE_DISABLE_EXPERIMENTAL_BETAS`, which turns the checks off. Elena gets the proxy to accept beta features, and once it does, she removes `CLAUDE_CODE_DISABLE_EXPERIMENTAL_BETAS`. Keeping both variables is the approach for a gateway or cloud provider that needs the betas switch.